Top-level effort on the Claude Messages API is the effort setting given at the top level of a request, as opposed to the per-message form. It shapes the rendered prompt. As a consequence, changing top-level effort in the middle of a conversation can invalidate the prompt cache, either entirely or in part, so cache health should be re-checked after such a change.